`--essay` and `--flashcards` are two method flags of the `session` skill in the law-student plugin of Anthropic's claude-for-legal repository. With `--essay`, the skill loads `bar-prep-questions`, runs N essay prompts and grades them by the essay-mode rubric. With `--flashcards`, it loads the `flashcards` skill instead and runs N cards in `--drill` mode. In both cases N is the number the student requested, such as the 5 in `Contracts 5 --essay`.